# Worked example: instructions and banners for one organization in Claude for Government

An organization owner in Claude for Government has three goals: have Claude write in plain language, post a standing notice in Claude Desktop, and invite members to bring over their earlier web work. Each goal maps to one setting on the **Config** page.

**Plain language.** The owner uses **Organization instructions** under Claude behavior, which apply to everyone in the organization in every product and default to None. Suppose the tenant already has this instruction:

```
Spell out acronyms on first use.
```

Organization-level text replaces the tenant's text for that organization and is not added to it. To keep both rules, the owner writes both:

```
Spell out acronyms on first use.
Write in plain language.
```

The change applies from each member's next message. Members will not see the text in their applications, and it guides Claude's responses without being an enforced restriction.

**Standing notice.** The **Claude Desktop banner**, under Appearance and Off by default, shows a persistent banner at the top of Claude Desktop. The owner cannot put the notice in the system-use notification shown at sign-in, because that is separate, fixed text that cannot be edited.

**Import invitation.** The owner turns on **Show the Claude for Government Web import banner**, also Off by default. It places a banner on Claude Desktop's home screen inviting members to import conversations and projects from Claude for Government Web. It needs Claude Desktop 2.9939.2 or later, and it appears only in organizations where Anthropic has enabled the import.